Byte-identical payloads do not guarantee a prompt cache hit on the Claude API. When one turn adds a lot of content, the earlier cache entry can end up out of reach, and `cache_creation_input_tokens` then approaches the full conversation size on each request. Payload diffing and cache diagnostics both come back empty. Count the positions the turn appended, treating a run of parallel tool calls as one. More than 20 means the previous entry fell out of the 20-block lookback window.